Lena, an operations analyst, has been rebuilding her company's Claude chat history from the events in an OpenTelemetry collector. Colleagues mention conversations that never appear in her export.

Cowork monitoring, on Team and Enterprise plans, does cover chats in the unified Claude experience, where Cowork and chat are one Claude. Such a chat follows the organization's **Content capture** checkboxes in **Organization settings > Data and privacy**, not the per-device `otlpContentCapture` key, and it can carry the selected content from its first message. The gaps are expected, though: some chats, including Incognito chats, send no events at all. Events therefore aren't a reliable record of chats.

For a record of chats, Lena should use the Compliance API instead, which requires an Enterprise plan. The collector remains useful for tracking activity from the chats that do send events.